**Hi all, new admin here. Most plugins in our company marketplace have no install setting at all. What decides whether staff can use them?**

The marketplace supplies the value. In the Plugins API for Claude Enterprise, an organization marketplace has a field called `default_installation_preference`. It acts as the organization-wide setting for every plugin in that marketplace that lacks a setting of its own.

If no one has ever chosen a default, the field reads `not_available`, and that is the organization-wide value those plugins take. Fetch the marketplace with `GET /v1/organizations/plugin_marketplaces/{marketplace_id}` (scope `read:plugins`) to see what yours holds. You may also come across members' personal marketplaces. On those the field is `null`.